Who supplies the agent loop separates Anthropic's two levels of Claude tooling. When the agent loop, tool execution, and runtime should be provided for you, the options are Claude Code, the Claude Agent SDK, and Claude Managed Agents. When you want to issue every Claude API request and process every response on your own, the fitting tools are the `ant` command-line tool, the client SDKs, and the libraries.